**Does the Activity Feed require a Compliance Access Key specifically?**

*My belief was that only the `sk-ant-api01-` keys from claude.ai work with Anthropic's Compliance API. Do I need one to see events across the organization?*

The scope decides it. Any key that has `read:compliance_activities` can read organization-wide activity events from the Compliance API's Activity Feed:

```
GET /v1/compliance/activities
```

A Compliance Access Key (`sk-ant-api01-...`, created in claude.ai) qualifies when it carries that scope. A Console Admin API key (`sk-ant-admin01-...`, created in the Claude Console) also works with the Activity Feed, although its scopes aren't selectable and depend on when it was created. Claude API keys (`sk-ant-api03-...`) and Analytics API keys don't work with the Compliance API. A call that exceeds a key's scopes returns a 403.